To let a small group of designers into Claude Design first and the rest of the organization later, an admin on an Enterprise plan can use custom roles. The relevant item in a role is listed under Artifacts and is called the Design capability. It gives the admin a way to open access in phases rather than to everyone at once.